An open workflow run in Claude Managed Agents can be cut short by the application's own cleanup code. To keep that from happening by accident, the client either lets every run finish or asks the agent to stop its runs, and only afterwards archives or deletes the session. An `idle` status is no substitute for this step, since both operations might fail with a 400 during a run. The call that ends a run when it goes through is `sessions.archive()`.